**The `none` value in `egress-check.sh`**

`none` is accepted by three values of the egress check script for self-hosted Claude Code runners behind the self-hosted Agent Proxy (public beta), and it marks a target that does not apply to your setup. Use it for `NODE` when the runner runs directly on a VM. Use it for `KUBE_API` anywhere outside Kubernetes. Use it for `LOCAL_SSH` in a pod or container, or on a VM that has no SSH server. A runner directly on a VM without an SSH server takes all three:

```bash
NODE=none
KUBE_API=none
LOCAL_SSH=none
```